Skills and connectors in Claude do not have to belong to a plugin. A skill is knowledge or a workflow that shapes how Claude works, and a connector links Claude to a user's tools. Either one can be added by itself. This suits personal context that applies to everything a user does in Claude and is not tied to any single plugin, where a plugin is a group of files built around one specific job.